**`include_archived`, `includeArchived`, `IncludeArchived`: one option, three spellings**

`include_archived` is the option that adds archived stores to a listing of a workspace's Claude Managed Agents memory stores (beta). Java and PHP name it `includeArchived`, and C# and Go name it `IncludeArchived`. An archived store is one that has been made read-only and can't be attached to new sessions. Such stores are excluded by default and appear only when the option is `true`. In Python:

```python
for memory_store in client.beta.memory_stores.list(include_archived=True):
    print(memory_store.id, memory_store.name, memory_store.archived_at)
```